A data team lead wants concrete examples before proposing a setup in which one AI agent writes and another checks the result and sends it back for revision. Anthropic's article "Common workflow patterns for AI agents—and when to use them" (March 5, 2026) calls this an evaluator-optimizer workflow and offers three cases where it works well. For API documentation, the generator writes the docs and the evaluator checks them for completeness, clarity and accuracy against the codebase. For customer communications, the generator drafts an email and the evaluator assesses its tone and policy compliance. For SQL queries, the generator writes the query and the evaluator checks it for efficiency and security issues. The third example matches the team's daily work, so the lead can propose an evaluator that reviews generated queries on those two points.